# Ask or Skip: A Decision Guide to the Solo Interview in litigation-legal

The `/cold-start-interview` skill, which sets up the practice profile for Anthropic's litigation-legal plugin, gives Claude several rules about which questions a solo practitioner should hear.

**Is the answer already obvious from earlier context?** Within Section S3 (Office management and landscape), skip it. Otherwise ask about each S3 topic: statute of limitations tracking, case management software, document storage, frequent fora, frequent adverse parties or counsel, the bench of co-counsel and referral attorneys, and conflicts clearance.

**Does the question concern board memos, reserve memos or outside-counsel directives?** Skip it entirely for a solo user.

**Does it belong to solo house style?** Ask it. Four subjects qualify: the format, tone and cadence of client updates; the retainer or engagement agreement template; privilege conventions, meaning marking and the review mechanic; and legal hold, which remains because a solo also has to think about preservation once litigation is anticipated.

**Is it about demand-letter posture (tone, time limits, marking, signer)?** Leave it for later. Posture is set per matter, not per practice. The signer is the solo lawyer, and the remaining choices turn on the particular dispute, so `/litigation-legal:demand-intake` raises them when it drafts.

**Is it in Part A of the firm-associate path?** Solo users go through all four parts of that path: the matter (Part A, 2 min), the theory (Part B, 3–4 min), seed documents (Part C, 3–4 min) and document review setup (Part D, 1–2 min). In Part A, ask for matter name, client, case number, court, side, stage and upcoming key dates. Skip the partner and senior associate question for solo or small practices without hierarchy.